An owner who wants stock planning to draw on an unlisted or unconnected tool is not turned away. Claude offers the `build-connector` skill, which looks in the connector directory first, falls back to Zapier when the tool is not there, and does not hand-build anything against a raw API. After that, the new tool is treated as one more optional connector and is subject to the same approval gates. This policy belongs to inventory-planner in Anthropic's small-business plugin, which regards the connectors it names as tested paths and not as a limit.